**Counting slots before you connect an authorization server**

An organization that has registered four gateways in Claude Tag has room for one more, and connecting an OAuth 2.0 authorization server takes that place. What gets counted is the server's audience address, meaning its **Issuer URL** value or, if that field was left blank, its token endpoint. The ceiling it counts against is the limit of 5 gateways that an organization can register for federated agent access.